A developer in Warsaw maintains resource files full of Polish text on Windows. After Claude Code replaced a few strings through PowerShell, she found question marks where letters like "ł" and "ż" had been. The affected files were UTF-8 with a BOM, the byte order mark at the start of a file.

Claude Code 2.1.359 (January 5, 2027) improved its PowerShell guidance on Windows for this problem. With the improved guidance, Claude is less likely to turn non-English text into `?` when it replaces text in UTF-8 files with a BOM. Two limits apply. The change lowers the likelihood without promising that it never happens, so reviewing the diff remains worthwhile. And files already changed aren't repaired: updating Claude Code won't bring back her lost letters, which she has to restore herself.